Nothing is installed yet at the parcel-locker company, but its engineer has already built and pushed container images that trust the office's decrypting proxy. He reaches the point of telling the deployment to use them and finds no configuration file to edit. His instinct is to draft a placeholder.

For an MCP tunnel in Claude Enterprise, no placeholder is called for. Pinning digests means pointing the deployment at each image built with the forward proxy's certificate authority (CA). Those edits go into the install's own files: `values.yaml` on Helm, or `.env` on Docker Compose, which accompanies `docker-compose.yaml`. If those files haven't been written, the engineer records the repository and the digest of every image that he built, whether `tunnel-gateway`, `tunnel-client` or both, and skips the file edits. For a new install, this forward proxy work comes before the Helm or Docker Compose setup begins.